**Keeping a cask-based Claude Code installation up to date**

New features and security fixes do not arrive on their own when Claude Code was installed as a cask, for example with `brew install --cask claude-code`. The user has to request them, using only the line that names the installed cask:

```bash
brew upgrade claude-code
```

```bash
brew upgrade claude-code@latest
```

This manual step applies because Homebrew installations of Claude Code have no automatic updates, unlike native installations.